`ZOOM_MEETING_NUMBER` holds the meeting identifier in a Zoom Meeting SDK integration for Unreal. The partner-built Zoom plugin in the GitHub repository anthropics/knowledge-work-plugins marks its requirement as "Join/start", meaning it is needed to join or to start a meeting. Three sources for the value are listed in the plugin's Unreal environment variables reference: the Zoom invite, the web portal and the Meetings API.